Before a group meeting, a principal investigator wants a short list of moves to offer trainees whose projects have hit a wall. He needs something they can remember without notes.

The Problem Inversion Strategies reference, part of the scientific-problem-selection skill in Anthropic's Bio-Research plugin, reduces the idea to one principle, "Turn a problem on its head," and three strategies. The first is to unfix parameters, meaning to loosen something the project has treated as fixed. The second says that if goal A cannot be achieved, the researcher should achieve a comparable goal B. The third is phrased as "I have the answer; what is the question?" and starts from the data already in hand. The investigator can write those three lines on the whiteboard and ask each trainee which one fits their obstacle.